Message Threads, an advanced feature of the Claude API, are used through the `thread` field and involve replay. A thread is not permanent: certain things end it, and rules determine how long it lasts. Adopting threads also means accepting limits, because some features are unsupported with them. Message Threads have their own availability and their own data retention terms.